**The /asana-setup command**

`/asana-setup` is the command to run after installing the Asana plugin for Claude Code. The plugin requires each user to set up their own Asana OAuth app, OAuth being the authentication method it uses with an Asana account. This command is how that setup gets done, and it is a one-time step:

```
/asana-setup
```